`inline-snapshot` is used by some tests in anthropic-sdk-python, the repository of the Anthropic SDK for Python. After making changes, a contributor updates these snapshots by rerunning the tests with two options:

```bash
./scripts/test --inline-snapshot=fix -n0
```

The `-n0` option disables parallel execution. It is needed whenever the `--inline-snapshot` option is used, because `inline-snapshot` is incompatible with pytest-xdist.